A community college wants its evening-class page to note who arrives, who departs and who is still waiting to be let in. Rafael, its web technician, needs the embedded meeting to tell his code when these things happen.

The Zoom Meeting SDK Web Client View delivers events through `ZoomMtg.inMeetingServiceListener('<eventName>', (data) => { ... })`, which takes an event name and a function to run. The Zoom plugin's Client View skill lists four user events: `onUserJoin`, whose data includes `userId` and `userName`; `onUserLeave`; `onUserUpdate`; and `onUserIsInWaitingRoom`.

Rafael makes one call per event that he cares about:

```javascript
ZoomMtg.inMeetingServiceListener('onUserJoin', (data) => {
  console.log('User joined:', data);
});

ZoomMtg.inMeetingServiceListener('onUserLeave', (data) => {
  console.log('User left:', data);
});

ZoomMtg.inMeetingServiceListener('onUserIsInWaitingRoom', (data) => {
  console.log('User in waiting room:', data);
});
```